Moving a request for an agent's versions from the Claude API to Claude Platform on AWS or to Google Cloud (Anthropic managed) changes the host and the credentials, yet two header values stay the same across the example requests. The version value is `2026-10-21`, sent as `anthropic-version`. The beta value is `managed-agents-2026-04-01`, sent as `anthropic-beta`. These examples belong to the beta Managed Agents endpoint List Agent Versions.